**Acceptance criteria: a non-promptable résumé tagger on the Claude API**

*Story.* Job seekers upload a résumé, and the job board suggests matching categories. The feature must be non-promptable, so the product has to enforce limits on what these end customers can send or see. It is accepted when all five criteria pass.

**1. The page shows our data.** Claude uses structured outputs to return category IDs, and our code looks up each ID to display our own label. The schema holds no open text field, because such a field wouldn't count as a limit.

**2. Uploads are handled as a possible source of instructions.** Files can carry hidden instructions, as can transcripts and web pages. A résumé might include a line in white text telling Claude to do something else. The implementation follows Anthropic's guidance on indirect prompt injection, the name for instructions that arrive through content Claude reads.

**3. Access matches the task.** Claude is connected to the category list and the uploaded file. The messaging tool and the employer database stay unconnected, since tagging doesn't need them.

**4. Both directions are screened.** A lightweight model checks what the job seeker sends and what Claude returns. Requests or replies outside the tagging task are declined. The guide "Mitigate jailbreaks and prompt injections" shows how to do the inbound check.

**5. The limit has been attacked.** Testers try to break it before launch, including with doctored résumés, and record the results. The same exercise is repeated whenever the model, the prompt or a feature changes.